A podcast hosting company runs the connector between Claude and its analytics server on Kubernetes, installed with Helm. The on-call engineer wants to be paged if certificate renewal breaks, and needs something specific in the cluster to monitor.

For a Helm install of the MCP tunnel stack in Claude Enterprise, that object is the `mcp-tunnel-cert-renew` CronJob. It runs the daily server certificate renewal for installs that use a setup token or their own certificate authority (CA), signing a new certificate when 30 days or less remain.

He configures an alert on the CronJob's failed Jobs. This matters because the expiry warning on the tunnel's page in claude.ai never covers the server certificate, and requests through the tunnel fail when that certificate expires. An install with another name uses it in place of `mcp-tunnel`.